Creating a new GrowthBook feature flag from the editor with a Claude marketplace plugin follows a two-step order given in the plugin's listing. GrowthBook API credentials are configured first, and the flag creation command can be run afterward:

```
/growthbook:gb-setup
/growthbook:flag-create
```

The first line handles credentials and the second makes the flag. Both commands are part of the GrowthBook Skills plugin.